**What exactly goes into the "fingerprint" that Claude's cache diagnostics saves, and what else is it used for?**

A fingerprint holds two kinds of data: hashes and token-count estimates. Raw prompt content is never part of it. The Claude API stores one for each request that includes the `diagnostics` object, keyed by the response `id`, so that a later request can be compared against it to locate a prompt cache divergence.

Three limits apply to fingerprints. They are retained for a limited time. They are scoped to your organization and workspace. They are not used for any purpose other than this comparison. A request that omits the `diagnostics` object produces no stored fingerprint at all.